**Q: I expected a coverage report to be mostly financials. Does Anthropic's initiating-coverage skill also chart the business itself, like its org structure and competitors?**

A: It does. Nine of the 25 required charts in the skill's Task 4 chart index cover the company and its market. The skill sits in the equity-research plugin of Anthropic's financial-services repository.

Five charts describe the company: company overview/timeline (chart_05), key milestones timeline (chart_06), organizational structure (chart_07), product portfolio overview (chart_08) and customer segmentation (chart_09).

Four more address the market and rivals: market size evolution, labeled TAM for total addressable market (chart_15), a competitive positioning matrix (chart_16), a market share breakdown (chart_17) and competitive benchmarking (chart_18). Their inputs come from the company research produced in Task 1, which must be complete before Task 4 starts.